# Worked example: an interrupted setup of the legal-clinic plugin

This example follows the instructions in the cold-start-interview skill of the legal-clinic plugin, from Anthropic's claude-for-legal repository. A supervising attorney is partway through configuring a clinic.

She has tapped through the role and integration checks in Part 0 and reaches Part 4, the seed documents, which needs typed answers or uploads. The skill has Claude ask for the handbook and wait until she responds. She could paste it or share a file path, but she says "skip for now." Claude is to flag that gap in the practice profile and note that `/ramp`, `/draft` and `/client-letter` will be thinner or fall back to defaults.

She then says "pause." The instruction is to write a partial configuration to `~/.claude/plugins/config/claude-for-legal/legal-clinic/CLAUDE.md`, with this comment at the top:

```
<!-- SETUP PAUSED AT: [section name] — run /legal-clinic:cold-start-interview to resume -->
```

Unanswered fields receive `[PENDING]` markers, which are distinct from `[PLACEHOLDER]`.

When she runs `/legal-clinic:cold-start-interview` later, the scripted greeting is: "Welcome back. You paused at [section]. Your earlier answers are saved. Pick up where we left off, or start over?" She resumes, and questions she has already answered are not to be repeated.

Before the profile is written, Claude must list everything skipped or answered with a placeholder, the handbook included, and ask whether to fill those items now or leave them. The skill forbids silent gaps, so each placeholder has to be her deliberate choice.

Had she taken the quick start instead, `/legal-clinic:cold-start-interview --full` would run the whole interview at any time, and `/legal-clinic:cold-start-interview --redo <section>` would redo one part.